**Code review: parsing Claude Code's managed settings event in Python**

This function processes attributes of the Claude Code OpenTelemetry event `claude_code.managed_settings_resolved` (v2.1.274 or later) after a collector has turned them into a dictionary:

```python
import json

def summarize(attrs):
    sources = attrs["managed_settings.sources"].split(",")
    if attrs.get("managed_settings.settings_truncated") == "true":
        return sources, None
    return sources, json.loads(attrs["managed_settings.settings"])
```

**`sources` isn't a delimited string.** Claude Code emits an array of strings, highest priority first, naming each managed source that delivers at least one policy key. It can be empty. It omits unreadable sources and those with only control keys, and it includes sources whose keys don't take effect under `first-wins`.

**The truncation check never matches.** `managed_settings.settings_truncated` is a Boolean, not a string. It is `true` when Claude Code cut the settings value at 8 KB of UTF-8, and a cut value isn't valid JSON, so `json.loads` would fail on it.

**The settings attribute can be missing.** `managed_settings.settings`, the redacted JSON string built from Claude Code's settings schema, needs `OTEL_LOG_MANAGED_SETTINGS=1` and is absent on `refused` events. The truncation flag appears only alongside it.

```python
def summarize(attrs):
    sources = list(attrs.get("managed_settings.sources", []))
    raw = attrs.get("managed_settings.settings")
    if raw is None or attrs.get("managed_settings.settings_truncated") is True:
        return sources, None
    return sources, json.loads(raw)
```

**Downstream use.** If the parsed result feeds a hook inventory, only fixed-option and numeric fields such as `type` and `timeout` are readable. Every hook command, URL, `matcher`, and `if` condition arrives as `"[REDACTED]"`. Keys that the schema doesn't declare never appear, so their absence says nothing about the policy on the machine.